Some edits to a Linked billing app in the Claude Platform OAuth beta go through with no confirmation dialog and leave the status untouched. **Save changes** stores what you altered on the **Appearance** or **Settings** tab, and uploading or removing a logo saves by itself. If Anthropic is reviewing the app at the time, it reviews the edited version instead. This applies whenever the Claude Console shows **Testing**, **In review**, or **Not approved**, including a live app with a change under review.